**API side or SDK side? Sorting OpenTelemetry imports for Claude tracing in PHP**

Two packages carry the word "SDK" in this setup. The Anthropic PHP SDK supplies `Anthropic\Client` for calling the Claude API. OpenTelemetry for PHP has its own `OpenTelemetry\SDK` namespace, beside `OpenTelemetry\API`. The tracing classes split between those last two.

| Class | Namespace |
|---|---|
| `Globals` | `OpenTelemetry\API` |
| `TraceContextPropagator` | `OpenTelemetry\API\Trace\Propagation` |
| `Sdk` | `OpenTelemetry\SDK` |
| `TracerProvider` | `OpenTelemetry\SDK\Trace` |
| `SimpleSpanProcessor` | `OpenTelemetry\SDK\Trace\SpanProcessor` |
| `ConsoleSpanExporterFactory` | `OpenTelemetry\SDK\Trace\SpanExporter` |

The last three rows stack into one expression when spans should print to the console. The provider wraps the processor, which wraps the exporter that the factory creates:

```php
$tracerProvider = new TracerProvider(
    new SimpleSpanProcessor((new ConsoleSpanExporterFactory())->create()),
);
```

`TraceContextPropagator` has two jobs, and both start from `getInstance()`. The first is at setup, where it is handed to the `Sdk` builder. A PHP OpenTelemetry setup built in code comes with no propagator registered, which is the reason the builder sets one together with the provider:

```php
Sdk::builder()
    ->setTracerProvider($tracerProvider)
    ->setPropagator(TraceContextPropagator::getInstance())
    ->buildAndRegisterGlobal();
```

The second job arises when a service skips the Anthropic SDK and reaches the Claude API over raw HTTP or through some other client. To tie the API spans to the service's trace, the code writes the active span's trace context into the headers of the outgoing request:

```php
TraceContextPropagator::getInstance()->inject($headers);
```

In that line, `$headers` holds the headers that the request will carry.